**Decision Guide: Paying for Claude Usage in Omni Analytics Through Linked Billing**

Omni Analytics is an AI analytics platform, powered by Claude and listed in the Claude Marketplace, that describes itself as built on a governed semantic layer so that everyone can ask data questions through its governed semantic model and context. It supports linked billing, a beta feature under which Anthropic bills a customer for the Claude usage that takes place in Omni Analytics. Four questions cover the terms.

1. **Does Anthropic bill your Claude Platform organization directly?** This is the condition for linking. When it holds, you can link that organization in Omni Analytics, and Anthropic then bills you for the Claude usage there.

2. **How will you pay Anthropic?** Two options are available: you can use an existing Anthropic commitment, or you can pay as you go.

3. **Are you counting on credits?** Some credits can't be used under linked billing, so holding credits does not guarantee that they apply to this usage.

4. **Does Omni Analytics charge you a subscription?** Any subscription that Omni Analytics charges is billed separately from the Claude usage.

A linked customer with an Omni subscription therefore has two separate charges: one from Anthropic for Claude usage, paid through a commitment or pay as you go, and one for the subscription.